**How to separate administrator, monitor and worker permissions for environments**

Three kinds of principal usually touch `/v1/environments` on Claude Platform on AWS, and the AWS IAM actions in the `aws-external-anthropic` namespace let you give each one a different set.

**1. Grant the administrator the lifecycle actions.**

| Task | Route | Action |
| --- | --- | --- |
| Create | `POST /v1/environments` | `CreateEnvironment` |
| List | `GET /v1/environments` | `ListEnvironments` |
| Edit | `POST /v1/environments/{id}` | `UpdateEnvironment` |
| Archive | `POST /v1/environments/{id}/archive` | `ArchiveEnvironment` |
| Delete | `DELETE /v1/environments/{id}` | `DeleteEnvironment` |

**2. Grant the monitor `GetEnvironment`.** A dashboard with this action can call `GET /v1/environments/{id}` and view work items through `GET /v1/environments/{id}/work`, `/work/{work_id}` and `/work/stats`. It cannot poll: `GET /v1/environments/{id}/work/poll` uses the GET method but belongs to `ProcessEnvironmentWork`.

**3. Grant `ProcessEnvironmentWork` to workers and nobody else.** A self-hosted sandbox worker is the process that picks up and handles an environment's work items. This action lets it poll, post results with `POST /v1/environments/{id}/work/{work_id}`, and call that route's `/ack`, `/heartbeat` and `/stop` paths. Only principals that run self-hosted environment workers should hold it. Attaching the `AnthropicSelfHostedEnvironmentAccess` managed policy is one way to provide it.

**4. Name actions explicitly when a role must never write.** Verb wildcards leave gaps here. A deny on `aws-external-anthropic:Delete*` leaves `ArchiveEnvironment` usable, and none of `Create*`, `Update*`, `Delete*` or `Archive*` matches `ProcessEnvironmentWork`. To close every write route under `/v1/environments` for the monitor, deny these five:

```text
aws-external-anthropic:CreateEnvironment
aws-external-anthropic:UpdateEnvironment
aws-external-anthropic:ArchiveEnvironment
aws-external-anthropic:DeleteEnvironment
aws-external-anthropic:ProcessEnvironmentWork
```